**Blank columns in a task report**

Aisha's dashboard shows the command line of every job still running when Claude Code finishes a reply. Many rows come up blank, and she assumed data was being lost.

The data comes from `background_tasks`, an array of in-flight tasks in the input of a Claude Code `Stop` hook, which runs when the main agent has finished responding. Several entry fields depend on the task's `type`:

| Field | Meaning | Present only for |
| :- | :- | :- |
| `command` | Shell command line, capped at 1000 characters | `shell` tasks and `monitor` tasks that run a command |
| `agent_type` | Subagent type name | `subagent` tasks |
| `server` | MCP server name | `monitor` and `MCP task` tasks |
| `tool` | MCP tool name | `monitor` and `MCP task` tasks |
| `name` | Workflow name | `workflow` tasks |

Her blank rows were subagent and workflow tasks, which have no `command`. She now reads `type` first and shows `agent_type` or `name` for those rows.